**We stream Managed Agents session events on the Claude API today and may move to AWS or Google Cloud. I assume each cloud has its own beta and version header values?**

They don't differ in Anthropic's example requests. For the Managed Agents Stream Events endpoint, `GET /v1/sessions/{session_id}/events/stream`, the Claude API, Claude Platform on AWS and Google Cloud (Anthropic managed) calls all carry the same pair:

```bash
-H 'anthropic-version: 2026-10-21' \
-H 'anthropic-beta: managed-agents-2026-04-01'
```

`anthropic-version` names the API version, and `anthropic-beta` names the Managed Agents beta. What changes between platforms is the URL and the way you authenticate. The Claude API example uses an API key as a bearer token, the AWS example uses SigV4 signing, and the Google Cloud example uses an access token from `gcloud`.